A test engineer has a few minutes before a meeting and wants to see an agent repair a broken test suite by trying a change, looking at the result and trying again.

The notebook `CMA_iterate_fix_failing_tests.py`, one of the Claude Managed Agents tutorials in Anthropic's claude-cookbooks repository, teaches this do → observe → fix loop and takes about 2 minutes to run. It reads the `iterate/` fixture in `managed_agents/example_data/`, which is a tiny `calc.py` package with three planted bugs and the matching test file.

The detail to watch is that the failures are not all independent. One of them is downstream of another, meaning that it fails because of a bug elsewhere. A careful agent fixes the root cause and then sees the second test pass on its own, without a separate patch.